Sorting by confidence in a ski resort's guest-comment viewer gives a strange order, and filtering by keyword means splitting text on commas. The developer traces both problems to one decision: every piece of Claude's answer was stored as a plain string.

Structured outputs on Claude Platform make Claude's response follow a JSON schema sent with the request, so each field can have its own type. The Python feedback classification example defines that schema as a Pydantic `BaseModel` subclass called `Classification`:

```python
from pydantic import BaseModel


class Classification(BaseModel):
    category: str
    confidence: float
    tags: list[str]
    sentiment: str
```

Two fields, `category` and `sentiment`, are `str`. The score in `confidence` is a `float`, which the viewer can sort numerically, and `tags` is a `list[str]`, which it can loop over directly. The example passes this class as `output_format` to `client.messages.parse()` with the model `claude-opus-5-6`.